The Playwright MCP server gives Claude a browser that it can navigate, click and read. It is a local Model Context Protocol (MCP) server, which Claude Code starts as a subprocess on your machine, and using it requires no account. Because it runs through `npx`, the machine must have Node.js 18 or later.